**How to lay out provider blocks in the Anthropic Terraform provider**

On the Claude API, a `provider "anthropic"` block supplies the identity that its resources use. Follow these steps to decide how many blocks and configurations you need.

1. **Count identities.** Each one beyond the first gets an aliased block, for example `alias = "research"`, `organization_id = var.research_organization_id` and `profile = "research"`. Resources choose it with `provider`; modules use `providers = { anthropic = anthropic.research }`.

2. **Separate organization access from workspace access.** To manage organization resources next to Claude Managed Agents resources, keep a workspace credential in the unaliased block and an organization-level profile in an aliased one, limiting each to the access it requires. Sign in with `ant auth login --profile admin --scope org:admin`, then give the block `alias = "admin"`, `organization_id = var.organization_id` and `profile = "admin"`. That block can't take `workspace_id`. Add `provider = anthropic.admin` to each organization resource or data source.

3. **Reset the active profile after logins.** Following `ant auth login --profile research`, a block without `profile` also uses `research`, unless an environment variable precedes it in the lookup order. An organization mismatch stops the provider before planning. `ant profile activate default` restores the earlier profile.

4. **Split configurations when Terraform creates the workspace.** Authentication happens ahead of planning and the credential fixes the workspace, so one apply can't both create it and manage Managed Agents resources there. Create the workspace and its federation rule first, then run a second configuration with a credential for it.

5. **Set `workspace_id` in that second configuration.** The provider then stops on a credential acting elsewhere. For an organization-scoped personal or service account key, the argument determines the workspace.